**I work in accounting and my colleague in sales says the IBISWorld plugin for Claude is meant for both of our fields, not just bankers. Is she right?**

She is. The IBISWorld listing in the Claude marketplace names banking, consulting, accounting and sales, and then adds "other strategic workflows", so accounting and sales both appear explicitly alongside banking. According to the listing, the plugin lets users do three things across those fields: size markets, forecast trends and assess risk. IBISWorld's listing also says this work can be done "without ever leaving Claude". The data behind those tasks, as the listing describes it, includes revenue and employment statistics, financial ratios, risk scores, cost structures and trade data.